**Q: I'm new to the Claude API. People keep mentioning "refusals." Is that just Claude saying no?**

The term means something more specific. Safety classifiers are checks that run on both the requests you send to the Claude API and the responses that come back. When a classifier declines a request, you receive a refusal, which is a normal response that holds either no answer or only part of one.

The cutoff can land in two places. It can come before any output, so you get nothing, or partway through, so the answer stops early. Your app needs to detect both cases, and it can usually still get an answer by fallback, which means sending the same request to another model.